Output that seems to begin midway through the agent's response can come from a race in the client. If a Claude Managed Agents client sends its opening message and only then subscribes, the agent may emit events in the gap, and the client never receives them on the stream. The fix in TypeScript is to make `client.beta.sessions.events.stream(session.id)` the first call:

```ts
const stream = await client.beta.sessions.events.stream(session.id) // first
await client.beta.sessions.events.send(session.id, {                // second
  events: [{ type: 'user.message', content: [{ type: 'text', text: 'Summarize /data.csv' }] }],
})
for await (const event of stream) {
  handle(event)
}
```